**Is the Code with Claude session "Giving Claude Code Eyes" only about video analysis, or does it say what the pipeline is used for?**

It names a purpose beyond the video work itself. The session's full title is "Giving Claude Code Eyes: Building a Local Video Intelligence Pipeline," and its description on claude.com says it covers extending the capabilities of Claude Code for two kinds of output: marketing assets and documentation. The description also mentions a "council" of Claude Code instances, meaning several instances of Claude Code working together. So the listing pairs the local video intelligence pipeline in the title with content creation as the goal and with multiple cooperating Claude Code instances.